Tell anyone who agrees to try your not-yet-live Linked billing app on Claude Platform (beta) that their organization will pay. Requests that you bill to a tester's organization are charged by Anthropic in real money, exactly as they would be for a customer. Each tester must also choose a monthly amount no higher than $50 USD when linking, so $20 qualifies and $75 doesn't. That amount is the monthly spend cap.